**We use Microsoft Foundry with the Locked down profile in Claude Desktop on 3P. That keeps conversations off Anthropic's infrastructure entirely, doesn't it?**

It doesn't. On Microsoft Foundry, the Claude models behind your inference endpoint run in an Anthropic-operated service. Conversation content therefore still reaches Anthropic-operated infrastructure, even under the Locked down security profile for Claude Desktop on third-party (3P). The same holds on the Claude API, on Claude Platform on AWS, and on Claude Models on Google Cloud (Anthropic managed). The profile does stop Anthropic from receiving the app's telemetry and logs, but conversations still go to your inference endpoint, and on these four providers they reach infrastructure that Anthropic operates.